A tabletop-game companion app keeps campaign history for each group of players. Its developer wrote a new container launch script and expected that, at worst, a mistake would leave the agent forgetful. Instead the session sits `idle` and the worker log says `the work item carried no sessions token`.

The app uses Claude Managed Agents (beta) with a self-hosted environment and memory stores, whose files the SDK's `EnvironmentWorker` downloads using the work item's per-session `secret`. While memory support is enabled on the worker, a work item lacking that `secret` for a session with stores attached fails; the worker will not run it without memory.

`ant beta:worker poll --on-work` passes the work item as JSON on stdin, so the script should extract the secret:

```bash
ANTHROPIC_WORK_SECRET="$(jq -r '.secret // empty')"
export ANTHROPIC_WORK_SECRET
```

It then forwards it with `docker run -e ANTHROPIC_WORK_SECRET`. The same message appears when self-hosted memory isn't enabled for the organization.